Three things make up what the `ant` CLI's browser session viewer (`viewer.html.gz`, served by `ant beta:sessions connect --web`) expects from the CLI process: an injected config, SSE frames and send bodies. Together they form a wire protocol whose implementation is split between two files in the anthropics/anthropic-cli repository. For the SSE frames, the file to read is `internal/sessions/web/hub.go`. For the config and the send bodies, it is `internal/sessions/web/server.go`.